Yusuf automates nightly batch jobs for a regional newspaper. As he sets up identity-based access to Claude for those jobs, he needs to add a new entry governing that access and review the entries his organization already has.

In the Claude API's beta reference, the resource he needs is a federation rule, part of workload identity federation (WIF). Creating a rule and listing rules share a path and differ by method:

```
POST /v1/organizations/federation_rules
GET  /v1/organizations/federation_rules
```

The `POST` creates a federation rule, and the `GET` lists federation rules. Neither accepts an Admin API key. Yusuf must authenticate with an OAuth access token that has the `org:admin` scope, obtained by running `ant auth login --scope org:admin` or from a workload identity federation rule.